Whenever Leila, a platform engineer, gives Claude Code a large refactor, she keeps switching back to its window every few minutes to check whether it has finished. She has even tried a kitchen timer, which only guesses at when the work will end.

A Stop hook solves this. It is a piece of Claude Code configuration that can be set up to send a desktop notification when a long task completes. With one in place, Leila starts the refactor, steps away from it and is notified on her desktop when Claude Code finishes.

The setup also makes a good tip for teammates. The Claude Code champion kit, a guide for engineers who help their team adopt the tool, uses a Stop hook as an example post: two short sentences about the notification, with the configuration shared in the thread.